To proofread 35 chapters of a cookbook side by side, a publisher's engineer began saving one proofreader agent per chapter, then wondered how many a coordinator could hold.

In Claude Managed Agents (beta), `subagents.predefined_agents`, the list of saved agents that an agent can delegate to, holds at most 20 unique agents. The cap is counted per list, so `workflows.predefined_agents`, which names the agents available to background workflow programs, has its own allowance of 20.

Her duplicates are unnecessary anyway. The coordinator can call multiple copies of each subagent, up to the session's thread limit, where a thread is the isolated event stream in which one agent works. A single proofreader entry takes one of the 20 slots and leaves the rest for different specialists, such as a unit-conversion checker. These lists use the `multiagent_20261001` type, which isn't available on Amazon Bedrock.